# Decision guide: polling or streaming a Claude Managed Agents session, seen from the rate limit

A developer who wants to follow a running session in Claude Managed Agents (beta, header `managed-agents-2026-04-01`) can retrieve the session repeatedly, list data repeatedly, or open a stream. For rate-limit purposes these three options belong to one category. Retrieve, list and stream are all read endpoints, and read endpoints are limited to 1,200 requests per minute for each organization.

Streaming therefore has no allowance of its own, and it does not draw on the create limit either. The comparison between approaches comes down to how many read requests each one sends per minute.

| Plan | Read requests in a minute | Within 1,200? |
| --- | --- | --- |
| Retrieve 50 sessions every 5 seconds | 600 | Yes |
| Retrieve 150 sessions every 5 seconds | 1,800 | No |
| Open streams for 150 sessions, once each, in that minute | 150 | Yes |
| Open 150 streams and also send 1,100 list requests | 1,250 | No |

Two further checks belong in the decision.

1. **Count the sessions being started.** Creating them is governed by the second endpoint limit, 300 requests per minute per organization for create endpoints. An application has to stay within both the create figure and the read figure.
2. **Look beyond the endpoint limits.** A "Yes" in the table says nothing about the organization's spend limits or its usage-tier rate limits. Both continue to apply to an organization that is comfortably under 300 creates and 1,200 reads per minute.